**Upgrading or rolling back a live Claude Mythos conversation**

Whether earlier reasoning survives a model switch depends on the direction. Upgrading mid-conversation from `claude-mythos-5` to `claude-mythos-5-2` preserves it. Rolling back loses the reasoning generated by the newer model, though no error appears, since the API removes it and completes the request. The cause is one-way thinking block compatibility: Claude Mythos 5.2 can read Claude Mythos 5's blocks, while Claude Mythos 5 is unable to read those of Claude Mythos 5.2.